Source clocks, the per-data-source table of timezones and skew in the Claude for Manufacturing config profile, are read by `root-cause-capa` and `daily-production-report`. If they are missing, both skills refuse to correlate across sources and report the alignment gap. A missing shift pattern and day boundary has its own effects: `root-cause-capa` cannot run its shift-clustering check, lists it among the checks that could not run, and treats cross-midnight attribution as unresolved, while `daily-production-report` cannot compute availability and so reports output only and says why.